### `Remote Control may not be available for this organization`

`Remote Control may not be available for this organization` is a message you can see when using Claude Code's `--teleport` flag. Despite naming Remote Control, it means that an Owner has not enabled cloud sessions for your organization. The wording comes from the fact that `--teleport` connects over the Remote Control session infrastructure that Claude Code cloud sessions also use, so its errors borrow Remote Control terminology.